**Updating `state` on a disabled telemetry destination (Claude API)**

An update to `state` has defined effects on a disabled telemetry destination, an OpenTelemetry destination registered with the Claude API. Setting `state` to `enabled` reverses any automatic disable, whichever reason the API recorded. Setting `disabled` on a destination that is already disabled keeps the reason it has. Both updates go through this endpoint:

```
POST /v1/organizations/telemetry_destinations/{destination_id}
```